The organization role is the single role that a member holds across a Claude Console organization, the kind for building with the Claude API. Admin and developer are examples. It is not the member's only role, because the member also has a workspace role in each workspace they can use. Workspaces are the parts of the organization in which requests to Claude run.